For months, whoever deployed the claims-summary tool at a pet insurance broker has pasted two identifiers by hand into the backend's settings. The agent and its environment are already defined with the Anthropic Terraform provider (beta), so the configuration can hand those values over itself through outputs of the `id` attributes:

```hcl
output "agent_id" { value = anthropic_beta_agent.assistant.id }
output "environment_id" { value = anthropic_beta_environment.dev.id }
```

Here `assistant` and `dev` are the resource labels in the configuration. The backend needs these IDs because starting work is its job: the provider does not create Claude Managed Agents sessions. A session is started either by the application or by a deployment (`anthropic_beta_deployment`) on its schedule. Terraform sets up the agent and the environment, and the broker's backend reads the two outputs and starts a session whenever a claim arrives.